**Most turns in my Claude chatbot eval score "good", yet when I read the transcripts the conversations clearly went wrong. What's happening?**

This is the pitfall of per-turn grading, where each assistant turn is judged independently. Suppose the assistant misidentifies the user's product in its first reply. Its later replies may be clear and sensible taken one at a time, but they are downstream of that wrong turn. A per-turn grader calls them "good" although the conversation isn't.

Switch to grading the conversation outcome, which is the recommended default for multi-turn inputs. Use per-turn grading only when you explicitly want it, and keep in mind that a good turn score can sit inside a failed conversation.